Claude Tag settings decide two things about Claude in Slack: whether it is on, and how it behaves. Behavior settings include Claude's instructions and its model. The Claude Tag API, a beta for Claude Enterprise organizations only, changes these settings through requests, so an administrator can fit Claude to each team without editing every channel in claude.ai.